**Repeated output after resuming a turn in Ruby**

Resuming a turn that was cut off mid-block makes the response send that block's output again. This happens in the Anthropic Ruby SDK's `client.beta.messages.stream` under the `resumption-2026-10-08` beta with `resumption` enabled. Code that reads through `stream.text` does not see the repeat, since those events are skipped there. Code that handles events itself can recognize them by the `replayed` flag, which is `true` on them.

```ruby
# stream is the resumed turn; repeated output is skipped
stream.text.each { |text| print(text) }
```